# Worked example: one session, two effort levels in the Claude Agent SDK

A developer is building a debugging agent with the Python Claude Agent SDK. The main agent tracks down a failing test. A subagent, a helper that the main agent spawns, only lists files and runs single greps.

**Step 1: pick the model.** The `model` option selects which model runs the session. Effort support varies by model, so the developer confirms that the chosen one accepts the effort parameter.

**Step 2: set the session level.** The `effort` option sets how much Claude reasons. Debugging and refactors fit `"high"`, which gives thorough analysis, so that value goes in the top-level `query()` options:

```python
options = ClaudeAgentOptions(effort="high")
```

The developer weighed the neighbors. `"medium"` offers balanced reasoning for routine edits and standard tasks. `"xhigh"` extends reasoning depth for coding and agentic tasks, but only on models that support it. `"max"` gives maximum depth and is meant for multi-step problems requiring deep analysis.

**Step 3: lower it for the helper.** Listing files or running one grep is simple, well-scoped work, and such agents should run at lower effort to cut cost and latency. The developer sets the `effort` field on the subagent's `AgentDefinition` to `"low"`, the level with minimal reasoning and fast responses that suits file lookups and directory listings. This per-subagent value overrides the session's `"high"`.

The main agent now reasons at `"high"` and the helper at `"low"`. Had the developer set `effort` nowhere, Claude Code would have resolved the level on its own.